**Q: My MCP server sends back structured data and links to resources alongside the normal output. I've read the `McpOutput` type in the TypeScript Agent SDK several times and can't see where those end up. What am I missing?**

Look at `tool_use_result`. `McpOutput` describes the result of an MCP (Model Context Protocol) tool, one named `mcp__<server>__<tool>`, as a string or an array of content blocks. When a result also carries `structuredContent` or resource links, `tool_use_result` is where the TypeScript Agent SDK puts it. Inside `tool_use_result`, the `content` member holds the `McpOutput` value, so the string or content blocks remain available there. That value may be `undefined` at runtime, although the exported type doesn't model this.